`IStatisticSettingContext` provides three query methods in the Zoom plugin's Meeting SDK for Windows example: `QueryVideoStatisticInfo`, `QueryAudioStatisticInfo` and `QueryShareStatisticInfo`. Each fills an `ASVSessionStatisticInfo` struct that the caller passes in. The example reads two fields from such a struct, printing `latency` in ms and `packetLossAvg` as a percentage. Below, `statsSettings` is the context pointer returned by `settingService->GetStatisticSettings()`.

```cpp
ASVSessionStatisticInfo videoInfo;
statsSettings->QueryVideoStatisticInfo(videoInfo);
std::cout << "Video latency: " << videoInfo.latency << "ms" << std::endl;
std::cout << "Video packet loss: " << videoInfo.packetLossAvg << "%" << std::endl;
```